**Q: We're about to wipe the stored credentials of a compromised MCP tunnel (Claude Enterprise). Should I keep a backup just in case, or does everything have to go?**

Decide this before you delete anything. If your security team needs evidence, first put one copy of the credentials in encrypted offline storage and keep it. That evidence copy stays after the cleanup is finished.

Beyond that copy, your deletion list should include your own certificate authority (CA), if you deployed one, and each other backup. Timing matters for the backups: delete any backup of these credentials when no install of the tunnel stack uses the CA. An ordinary just-in-case backup therefore goes on the list of things to delete.